A request with a bad signature should get a 401 and start no work on a webhook-triggered self-hosted worker for Claude Managed Agents (beta). In Python, install the SDK with the extra `anthropic[webhooks]` so that the `standardwebhooks` package and its exception class are available. Inside the handler, take the body bytes `raw` and the `headers` dictionary and check them first:

```python
try:
    event = client.beta.webhooks.unwrap(raw.decode(), headers=headers)
except standardwebhooks.WebhookVerificationError:
    return {"error": "signature verification failed"}, 401
```

Here `client` is an `anthropic.AsyncAnthropic` object, and the verifying call is its `beta.webhooks.unwrap` method.